**The `PluginMarketplace` object returned by Update Plugin Marketplace**

`PluginMarketplace` is the object that the Claude API's Update Plugin Marketplace endpoint returns after setting a marketplace's default installation setting. The example 200 response below shows a marketplace owned by the organization. The endpoint is part of the Plugins API, open to Claude Enterprise organizations only; Claude Platform (Claude Console) organizations and those with HIPAA readiness enabled are excluded.

```json
{
  "id": "marketplace_01HxQ3v9KpZ2mTn8RwLc4Ys7",
  "created_at": "2026-03-14T09:26:53.589793Z",
  "default_installation_preference": "auto_install",
  "last_sync_ended_at": "2026-03-14T09:26:53.589793Z",
  "last_sync_read_sha": "9fceb02d0ae598e95dc970b74767f19372d61af8",
  "name": "engineering-tools",
  "owner": {
    "type": "organization"
  },
  "source": "directory",
  "sync_status": "success",
  "type": "plugin_marketplace"
}
```